Lena handles the help desk at an architecture studio. A familiar address range has vanished from the organization's IP allowlist, and she wants to know whether someone removed a live entry or merely tidied up an unused one.

An `org_ip_restriction_deleted` activity in the Compliance API answers this:

```
GET /v1/compliance/activities?activity_types[]=org_ip_restriction_deleted
```

The optional `ip_range` field names the range removed from the allowlist, for example "192.0.2.0/24". The optional `ip_range_active` field describes its state before removal: true means it was active on the allowlist, and false means it was saved but inactive. A false value would tell Lena the removed entry was not switched on.

Activities recorded before these fields were added carry neither one, so a missing value on an old deletion should not be read as false.